When writing instructions that tell an agent where its input is, use the full sandbox location rather than the short value given at mount time. In Claude Managed Agents (beta), a CSV that the agent opens at `/mnt/session/uploads/data.csv` got there through a file resource whose `mount_path` was `/data.csv`. The platform places that path under the session's uploads directory, so a prompt saying "read `/data.csv`" names a location other than the mounted one.